**After removing a tester from my Linked billing app, should I hit Save changes?**

*Adding testers needed a save, so I assume removing does too.*

It doesn't. Confirming with **Remove** is enough. Saving matters before the removal: the Claude Console won't let you remove a saved test user while the **Settings** tab has unsaved changes. For a Linked billing app (beta), the order is:

1. Clear any pending edits on the **Settings** tab with **Save changes** or **Discard**.
2. Remove the person's address from the **Test users** list.
3. Click **Remove** when the Console asks.

Be sure before step 3, because removing a test user ends every connection to your app that they approved.